Since her client adopted automated code review, a penetration tester finds fewer flaws before launch, and each one takes longer to uncover. Anthropic Deputy CISO Jason Clinton described this pattern in his July 21, 2026 article "How Anthropic secures its AI-native software development lifecycle." With AI, he wrote, fewer vulnerabilities reach the deploy stage, but those that survive are among the most subtle and difficult to catch.

He also saw AI as part of the solution. In his view, AI models are better at the multi-step, cross-component reasoning that can catch a greater percentage of these complex vulnerabilities. His example was a disclosure that Anthropic made in February, that Claude had discovered and helped to fix more than 500 high-severity vulnerabilities in open-source software (OSS).